Exit in Claude Code became stricter about background commands in version 2.1.300. When Claude Code exits, background commands are asked to stop, and any command still running 1.5 seconds after that request is force-killed. Before this change, background commands could be left running when Claude Code was in fullscreen mode.